Dario, a recruiter, linked some of his tools to his own claude.ai account. When he messages Claude one-to-one in Slack, it can use them. In the hiring team's channel, he can't tell whose access Claude is working with.

Claude Tag distinguishes two kinds of connector. Connectors that an admin adds hold Claude's own credentials and belong to the agent identity, not to any person. Personal claude.ai connectors, like Dario's, apply in one-to-one DMs. In a channel, Claude can also use a member's own connectors, but only for that member's own tasks and only after the member allows it. Dario therefore has two routes in the hiring channel. For his own tasks, he can allow Claude to use his personal connectors there. For a tool that the whole channel needs, an admin adds a connector with a dedicated account for Claude.